**Pull request description: repository skills and workflow runs for the catalog agent**

*Product: Claude Managed Agents*

**Summary.** This change stops uploading our skills and turns on dynamic workflows, the feature that lets the agent run many agents in phases as a background workflow run.

**Change 1: skills move into the codebase.** Our skills now live in `.claude/skills` at the root of this GitHub repository. Claude Managed Agents can load skills from a GitHub repository as the alternative to uploading them, which suits us because we want them kept with the code. Reviewers should confirm two things:

- The directory is at the repository root. Discovery looks for a root-level `.claude/skills`.
- Testing uses a fresh session, because discovery takes place at session start.

**Change 2: dynamic workflows.** The setup comes in two parts, and this pull request contains both. The first is the setting on the agent:

```
multiagent: {type: "multiagent_20261001", workflows: {type: "enabled"}}
```

Please check the type string character by character: it is `multiagent_20261001`.

The second part is a line in the system prompt that tells the agent when to start a run. The wording is our own:

> Start a workflow run when a request covers hundreds of product listings.

**Rollout.** We keep this agent as a version-controlled file, so the change ships by editing the file and re-running `ant apply`. An update made outside the files would make the next `ant apply` refuse to run. The update produces a new version of the agent. Sessions that are already running stay on the version they pinned, and new sessions get the latest one unless they pin a version explicitly.